**Asking the API itself why a token isn't working**

Rather than guess at a fallback credit problem, a developer can have the response state a reason. The method is a test retry that includes the refusal's credit token, after which the `reason` field in the response is read. Budget for it, since Claude Platform bills that request. This debugging step is part of the fallback credit beta (`fallback-credit-2026-07-01`), which covers retries of refused requests on another model, and the setting that goes with the token is `mode: "best_effort"`.